The coordinator's web tool domain lists are the ones a tools update modifies on an idle multiagent Claude Managed Agents session. Its new `allowed_domains` or `blocked_domains` for `web_search` and `web_fetch` bind every thread, starting with that thread's next turn. Lists that belong to a roster agent (an agent the coordinator can call) are untouched and keep the values they had when the session was created.